Admins whose organization has zero data retention, customer-managed encryption keys, the HIPAA-ready configuration, Access Transparency, IP allowlisting or other special data-handling terms shouldn't add one particular protein database plugin, because its sign-in won't accept them. The same exclusion covers K-12 schools, Claude for Teachers accounts and Claude Console accounts. The plugin with these restrictions is mgdb, the metagenomic database in the Claude marketplace.